A developer of an AI research-notes tool charges customers by token use. His metering code reads `usage.input_tokens` and `usage.output_tokens` from each response. After he let refused requests move to a second model, his totals began to run below what the requests really consumed.

He had turned on server-side fallback, a beta Claude API feature (header `server-side-fallback-2026-07-01`) in which one request can involve more than one attempt. The top-level `usage` counts describe only the attempt that produced the returned message. They never add together tokens from different models, so a declined first attempt is absent from them.

The complete record is `usage.iterations`, which holds an entry for each attempt. His metering should walk that array and price billed attempts by each entry's `model`, since every attempt follows the prices of the model that ran it. Some declined attempts report tokens without being billed.